Anthropic's article "Don't let infrastructure slow down your agent build" says an agent needs to be evaluated before any production launch. A team gains confidence in the agent by running evals on realistic data, through the same gateway and runtime that the agent will use in production. The article gives evals a second role: they supply a set of target outcomes and a bar to build against while the team iterates on the agent's specification, a process known as "hillclimbing."